**Timing a late result around `pause_turn`**

A late result is the `tool_result` that delivers an async call's outcome after an earlier one with `status: "running"`. On the Claude Messages API, its timing changes when the latest response has `stop_reason` `pause_turn` and a server tool or MCP connector call without a result. Send that paused response back by itself, and repeat if the reply is paused too. The late result belongs after the next response that isn't paused. The API would accept it earlier, but Claude might mistake it for text in the other tool's output.